**Leak scenario: someone gets hold of our staging Developer API key for Claude Platform. Can it reach production's workspace?**

Check the key's scope. Developer API keys are scoped either to one workspace or to the organization.

If the key is scoped to the staging workspace, it can only access resources inside that workspace, so production's resources are beyond its reach.

A key scoped to the organization isn't pinned to a single workspace. The caller picks the workspace by sending a workspace ID header on each Claude API request. That suits a service that works across several workspaces, but the one-workspace boundary doesn't apply to it. For a credential that should stay inside staging, use a workspace-scoped key.